**What will Enterprise Frontier Safeguards add to our bill?**

Anthropic charges nothing for Enterprise Frontier Safeguards (EFS, in beta) itself. The costs appear on your cloud provider's bill, for the bucket you host on Amazon S3 or Google Cloud Storage and for your keys. The provider bills you for:

- Storage
- Reads
- Writes
- Key operations
- Any network transfer that applies

Pay attention to the last item when estimating. Anthropic accesses your bucket for reads and writes from its own regions, and this can affect what you pay for network transfer.